Anthropic's analytics APIs come as a pair: the Claude Enterprise Analytics API and the Claude Code Analytics API. Each returns aggregated usage and cost figures, and their audience is IT, FinOps, and platform teams. The Compliance API serves a different group, namely security, legal, and compliance teams, and returns records of individual events, such as an Activity Feed entry of type `claude_chat_created`.